**Q: Our MCP event streams go through a load balancer and a corporate egress proxy. What heartbeat interval keeps quiet streams from getting cut?**

Pick one shorter than the idle timeouts along the path. The MCP Events extension (SEP-3415, created 2026-10-05) says each side, client and server, SHOULD keep the `events/stream` heartbeat interval below the idle timeouts of the intermediaries it knows about. The server's load balancer and the client's egress proxy are typical examples, and such intermediaries commonly close idle connections after 60 to 100 seconds.

On the client, suggest a suitable value with `heartbeatMs` in the `events/stream` params. On the server, account for your load balancer when granting `heartbeatMs` in `notifications/events/active`; that grant is the interval actually used. The recommended default of 30 seconds sits under that common range.